**Worked example: a new `message_delta` field reaches the Anthropic SDK for Rust**

Suppose code generation adds a list-valued field to `message_delta`, a streaming event whose fields the SDK's accumulators copy into the accumulated message. The CLAUDE.md file of anthropics/anthropic-sdk-rust sets out what a contributor does next.

**The risk.** The accumulators copy `message_delta` fields by hand. A field that nobody adds to that list is dropped quietly, and for this reason the list needs a tripwire test.

**The order of work.** Handle the field for stable and for beta, then update the tripwire. Both are needed because stable and beta are parallel copies, in the generated types and in the hand-written helpers over them. A change to one means checking its twin.

**The merge rule.** A field is applied only when it is present. Assume that the accumulated message already holds two items in the new list:

- If the event omits the key, the two items stay.
- If the event carries one item, that item replaces both.
- If the event carries an empty list, the list becomes empty, because a present value replaces the earlier one.

Usage counters have one extra rule: a `null` counter counts as omitted, so the earlier number is kept.

**The tests.** Hand-written tests are for hand-written code such as this copying logic. Generated code is covered by generated tests, which are added in the generator. A test of what goes on the wire starts a scripted server from `tests/support` and asserts on the request it got. A test that must also run without reqwest uses `transport::mock`, where `MockHttpClient` supplies the answers and `InstantSleep` handles the waits.